# High-Level Design compared with Deep Dive in the system-design skill

The `system-design` skill, part of Anthropic's Engineering plugin in the `anthropics/knowledge-work-plugins` repository, gives Claude a five-step framework for architecture work. Requirements Gathering is step 1, High-Level Design is step 2, Deep Dive is step 3, Scale and Reliability is step 4, and Trade-off Analysis is step 5. Steps 2 and 3 touch some of the same subjects, so it helps to know which item sits where.

**Length.** High-Level Design lists four items: a component diagram, data flow, API contracts and storage choices. Deep Dive lists five: data model design, API endpoint design, caching strategy, queue/event design, and error handling and retry logic.

**APIs.** Both steps deal with APIs under different names. API contracts belong to High-Level Design. API endpoint design belongs to Deep Dive, and that is the item where the skill mentions REST, GraphQL and gRPC.

**Data.** At the high level, the skill asks about data flow and storage choices. The design of the data model comes one step later, in Deep Dive, together with the caching strategy.

**Items without a same-named counterpart.** The component diagram is listed only under High-Level Design. Queue/event design is listed only under Deep Dive, as are error handling and retry logic.

Someone deciding where the system's data is stored is therefore working on a step 2 topic, while someone choosing between REST and gRPC for an endpoint, or planning retries, is working on a step 3 topic.